"Restrict verified-domain connectors to your enterprise" is offered on the Claude Enterprise plan, where it stops Claude accounts outside the organization from connecting supported services with a verified-domain email address. Three kinds of role have access to it: Owners, Primary Owners, and custom roles whose Identity & Access permission is set to Manage. There is also a prerequisite: the Enterprise organization has to verify at least one domain before the setting can be turned on.